# Briefing: adopting the merchant agent from Claude Commerce Agents

**Subject.** The merchant agent in the `anthropics/commerce-agents` repository, and what a team takes on by deploying it.

**What it does.** The agent explains performance, keeps listings maintained, acts on inventory and order alerts, handles pricing and promotions, and drafts campaigns. Five flows make up this behavior, each a skill in `merchant-agent/skills/`.

**How its changes take effect.** Every write the merchant agent makes is a staged change. It waits until a person approves it, and the host's approval surface is what applies it. The same restraint holds across the repository: nothing there changes a live listing, charges a card or places an order. On the shopping side, `checkout` only renders the cart, and the host application completes it.

**What the deploying team provides.** The team implements `MerchantBackend` over its own analytics, catalog, inventory, pricing and campaign systems. It is also responsible for business rules, authorization and compliance, which the repository assigns to the deployment.

**Where to read further.** Three documents in the repository's `docs/` directory address deployment work:

- `safety.md` lists the enforced rules.
- `backends.md` describes how to map a deployment's systems.
- `deployment.md` deals with other platforms.

For the design decisions behind the repository, the blog post "The anatomy of effective commerce agents" (claude.com/blog/the-anatomy-of-effective-commerce-agents) gives the explanation.